# Design note: a tool that reconciles Claude API federation rules

Our tool compares desired federation rules with the ones in the organization and calls `POST /v1/organizations/federation_rules/{federation_rule_id}` to close the gaps. A federation rule lets an external OIDC identity receive an OAuth access token. The behavior of the endpoint leads to these design choices.

**Update or create.** Two differences cannot be resolved by an update. The `issuer_id` of a rule never changes, so the tool treats a different issuer as a different rule. Archived rules answer updates with 400, so the tool creates a new rule for them.

**Whole-object fields.** When `match` or `target` is set, it replaces the stored object entirely. The tool therefore sends the complete desired object, never a fragment. Because every populated matcher field must pass, adding a field adds a condition. The target is currently always of type `service_account`, so no other type is modeled.

**Checks before sending.**

- Referenced service accounts and workspaces must exist in the organization, since invalid references return 400.
- For GitHub Actions, GitLab, Buildkite, Terraform Cloud and Google issuers, the match must constrain tenant identity. Accepted forms are an identity-bearing claim, a subject prefix that pins the tenant (such as `repo:YOUR_ORG/...`), or a CEL condition on one of those identity claims (such as `claims.repository_owner`).
- `token_lifetime_seconds` must lie between 60 and 86400. The tool presents it as an upper setting, because tokens are capped at `max(60, min(this value, 2 × remaining assertion validity))` seconds.

**Membership.** Rules enabled through `workspace_ids` or `applies_to_all_workspaces` require the target service account to belong to the workspace a token is scoped to. The tool skips this check for the default workspace, where membership is implicit, and for rules with only the legacy `workspace_id` binding, which do not enforce it.